**Claude Marketplace: three ways for builders to appear**

Claude Marketplace gives those who build on Claude three ways to appear in it, according to Anthropic:

1. List a connector or plugin built on MCP and Agent Skills.
2. Apply to list a Claude-powered product.
3. Join the Claude Partner Network to appear as a service partner.

These routes match the three categories that Claude Marketplace brings into one place: connectors and plugins, Claude-powered agents and products, and service partners.